Staying in the conversation with Claude while consulting a treasury management system is the aim described for one plugin in the Claude marketplace. Its listing says the system becomes a native part of the user's AI workflow. The plugin making this claim is Embat, which, by the listing's account, answers plain-language questions using the user's real numbers.